Late on a Friday, Noor has doubts about a teammate's pull request that already has a passing approval check. She asks for a second automated review and assumes the merge will wait for it. Minutes later the pull request has merged, while the review is still running.

Noor used the Claude Approvals command that reruns one classifier, here Code Review:

```
@claude approvals rerun claude/code_review
```

A rerun doesn't necessarily put the **Claude Approvals** check on hold. The classifier's earlier answer can count until the new one arrives, so a pull request with a passing check can merge before the rerun finishes. This applies to a custom classifier such as `repo/change_risk` as well, and the run is billed.

Next time, Noor asks her teammate directly to hold the merge until the new answer is in.